**Architecture decision record: a separate Google Cloud project for the research team**

*Status: accepted. Platform: Claude Models on Google Cloud (Anthropic managed), the Claude API run by Anthropic and reached through a Google Cloud project.*

**Context.** The research team's experiments have unpredictable costs, and we want a monthly ceiling on that team alone.

**Option A: limit one workspace in the shared project.** Any workspace except the Default Workspace can have its own spend limit. Rejected, because IAM roles granted on a project let the team use every workspace in it. The limit would restrict one workspace and leave the team free to spend in the others.

**Option B: lower the shared organization's limit.** **Monthly spend limit** covers the whole Anthropic organization, so production traffic would share the ceiling. Rejected.

**Option C: a dedicated project.** The team gets its own Google Cloud project, and we limit that project's Anthropic organization. Accepted.

**Implementation.** Account setup for the new project includes enabling both services:

```bash
gcloud services enable claude.googleapis.com \
  anthropic-managed-claude.cloudpartnerservices.goog \
  --project=my-project-id
```

Replace `my-project-id` with the new project's ID. After setup, open the Claude Console, go to `platform.claude.com/spending/spend-limits`, and set **Monthly spend limit**. Before anyone sets it, the field displays the usage tier's cap, or **No limit set** when the tier has no cap. At least one recipient for spend limit emails is required, and the Console prompts for one if none exists.

**Consequences.**

- The team's requests return the spend limit error at the limit.
- Spend toward the limit is measured at list prices, with no discounts applied.
- The stop is delayed. Recent usage can take a few hours to count, requests can keep succeeding in that period, and we pay for them. We therefore set the limit below the approved budget.